Testing a plant's declared clocks requires one event that two systems both recorded. A shipment can serve if it shows up in the ERP and the planning export. So can a downtime event logged in the maintenance record and visible in the historian window, or a production work order whose completion is timestamped in the ERP as well as the MES export. These are the examples that `time-config.md` offers for the offset self-check in the Claude for Manufacturing plugin.